Thinking blocks from Claude Fable 5.2 and Claude Mythos 5.2 are read by no model released earlier. Every move from them to an earlier model, such as Claude Fable 5.1, Claude Opus 5.5 or a refusal-fallback model, is therefore a downgrade. The Claude API leaves the blocks out of that call with reason `model_binding_mismatch` and returns 200, whether `prefix_mismatch_behavior` is `"error"` or `"drop_block"`. The reasoning is lost for that request, while the request itself succeeds.